**How do I actually run the install for MCP Tunnels on Kubernetes without typing my token on the command line?**

MCP Tunnels (private beta) installs from a Helm chart. Generate a Tunnels API token at claude.ai → Organization Settings → Connectors → Tunnels API, add at least one route to `values.yaml`, and read the token into an environment variable with hidden input before installing:

```shell
read -rs API_TOKEN && export API_TOKEN

helm install mcp-tunnel \
  oci://us-docker.pkg.dev/anthropic-public-registry/charts/mcp-tunnel \
  --version 0.1.0 \
  --namespace mcp-tunnel --create-namespace \
  -f values.yaml \
  --set api.token="$API_TOKEN"
```

The dedicated `mcp-tunnel` namespace is recommended for isolation. Revoke the API token as soon as the install completes. Setup uses it to provision the tunnel and register your CA certificate, and the MCP Gateway does not need it at runtime.